**Q: What's included in the Claude Team plan for scientists? Is there a seat minimum?**

Anthropic's Claude Team plan for scientists includes everything in Claude Team. For the research work itself, a group gets Claude Science (Anthropic's workbench for scientific research, which runs analyses and searches databases), Code, Cowork, file creation, shared projects, and built-in plugins for research databases. For managing the account, it gets single sign-on along with central billing and administration. The minimum purchase is 1 seat, so a group does not have to buy several seats to use the plan.